**Two exemptions in the prefix check's tool comparison**

The prefix check in Claude's preserved thinking tests whether the conversation before a `thinking` block is unchanged, and its tool comparison has two exemptions. First, the same tools may appear in a different order. Second, a tool with `defer_loading: true` is left out of the comparison. The second exemption is temporary, lasting only until something references that tool. Both apply on Claude API models that run the check, Claude Fable 5.1 among them.